**Claude Enterprise at Advantage Solutions**

Advantage Solutions, a North American provider of retail solutions for consumer packaged goods brands and retailers, began deploying Claude Enterprise after an enterprise AI diagnostic in Q1 2026. According to Anthropic's case study, the deployment covered three areas: workforce operations, finance and corporate communications. Its stated aim was to redirect hours spent on manual work toward training and customer-facing work.